A developer at a bicycle repair chain has a folder of old conversation logs from the Claude agent that helps the mechanics. He would like the agent to draw on that history instead of starting blank each time, and he wonders what he would actually build if he attended a hands-on session about it.

The Code with Claude workshop "Agents that remember" describes two steps. Participants first wire persistent memory onto a Claude agent, meaning memory that outlasts a closed session. They then use Dreaming to "batch-consolidate past transcripts into structured recall," which processes earlier session records as a batch and turns them into organized material the agent can recall.

According to the workshop description, attendees finish the 45 minutes with two things: an agent that remembers across sessions, and the knowledge to set this up for their own agents.